"The summary is only two sentences, so the cap can be tiny," reasons a developer whose coworking-space app condenses member suggestions for the community manager. The app calls Claude Haiku 5.5 at `low` effort, the model's cheapest and fastest level, and the plan is to size the output limit to fit those two sentences and nothing more.

That sizing overlooks thinking. Even when Claude Haiku 5.5 runs at `low` effort for speed, `max_tokens`, the hard limit on the generated response, should leave room for it. A value of 1024 does so for a two-sentence summary, as in this Python SDK request:

```python
client = anthropic.Anthropic()

message = client.messages.create(
    model="claude-haiku-5-5",
    max_tokens=1024,
    output_config={"effort": "low"},
    messages=[
        {
            "role": "user",
            "content": "Summarize this member suggestion in 2 sentences: [suggestion]",
        }
    ],
)
```

Here the prompt asks for the short length, while `max_tokens=1024` serves as the outer limit.